Nadia's Claude Code plugin watches a build log in the background. In her nightly script, which launches Claude Code with `-p`, the watching never begins. In a daytime session she sees the reverse: she disabled the plugin, yet the log watcher keeps running.

Both behaviors are expected for plugin monitors, the background shell commands whose output reaches Claude as notifications. Monitors don't start in non-interactive mode with the `-p` flag, so her nightly script can't rely on them.

Disabling a plugin mid-session doesn't halt them either. Claude Code leaves monitors that are already running in place, and they stop when the session ends. To stop the watcher after disabling the plugin, Nadia ends the session. Until then the command keeps running with her full user permissions, outside the sandbox.